A Messages API request to Claude Fable 5.2 can be rejected after an application rewrites an earlier message, alters its tools, or edits the system prompt mid-conversation. The same edit sent through the Message Batches API leads by default to dropped thinking blocks rather than a rejection. Both outcomes come from preserved thinking: on Claude Fable 5.2, a change to the history between requests invalidates the thinking blocks located after the point of the change.